**We run our own MCP server. Where do I tell Claude Managed Agents its URL?**

Declare it on the agent. In the Python SDK, the beta call `client.beta.agents.create` has an `mcp_servers` parameter, a list in which each MCP server (a server that exposes tools to the agent) gets a type, a name and a URL:

```python
agent = client.beta.agents.create(
    name="MCP Agent",
    model="claude-opus-5-6",
    mcp_servers=[
        {"type": "url", "name": "my-tools", "url": "https://my-mcp-server.example.com/sse"},
    ],
    tools=[
        {"type": "mcp_toolset", "mcp_server_name": "my-tools"},
    ],
)
```

The `name`, here `my-tools`, is how the `mcp_toolset` entry in `tools` refers to the server. Leave authentication out of this declaration, because credentials belong in a vault that the session attaches through `vault_ids`.